**`@path` expansion in `ant`: two supported places, two caveats**

`@path` is how Anthropic's `ant` CLI inlines a file into a Claude API request. It is expanded in a stdin body and in a structured flag value (a flag given as relaxed YAML or JSON). There, a quoted string like `"@./prompt.txt"` is replaced by the file's contents:

```yaml
system: "@./prompt.txt"
```

Two caveats apply. Plain scalar flags do not expand `@path` reliably, and some nullable strings inside an object in a stdin body send the path as text.